Once permission prompts are gone from a Claude Code session, nothing pauses to catch a mistake, and protection of your system falls to the isolation boundary. That boundary must enclose file tools, MCP servers, and hooks as well as shell commands, so it should always be a container, a VM, or the sandbox runtime, which is a beta research preview. This is the rule for sessions started with `--dangerously-skip-permissions`, under which Claude acts without asking, apart from the actions no mode auto-approves.